**How a team limits who can do what with its API access**

A team that wants to manage its API access securely can give different people different permissions in the Claude Console. The mechanism is role-based access, and there are six roles to choose from. They are named Admin, Billing, Developer, Limited Developer, Claude Code User, and User, and each comes with a defined set of capabilities. For example, a Developer can manage API keys, while someone with the User role cannot view them.